For a first trial of the Claude Message Batches API from C#, a single request saying "Hello" is enough. That request needs a label, a model, a token limit and a user message. In the Anthropic C# SDK these become `CustomID`, `Model`, `MaxTokens` and a `UserMessageParam` inside `Messages`. The entry goes into the `Requests` list of a `BatchCreateParams`, which an `AnthropicClient` named `client` submits through the awaited method `client.Messages.Batches.Create`:

```csharp
var batch = await client.Messages.Batches.Create(new BatchCreateParams { Requests = [ new() { CustomID = "req-1", Params = new() { Model = "claude-opus-5-6", MaxTokens = 1024, Messages = [new UserMessageParam { Content = "Hello" }] } } ] });
```